Every hour a sailing club's website publishes a wind map at a fixed web address. A volunteer wrote a Python job that fetches the map, encodes it as base64 text, and sends it to Claude for a short summary. Most of the script is fetching and encoding.

Since the picture is already online, a URL image block in the Claude API removes that work. Its `source` has only two keys, `type` set to `"url"` and `url` set to the address, so the client code never reads or base64-encodes the file.

```python
import anthropic

client = anthropic.Anthropic()
response = client.messages.create(
    model="claude-opus-5-6",
    max_tokens=16000,
    messages=[{
        "role": "user",
        "content": [
            {"type": "image",
             "source": {"type": "url", "url": "https://example.com/wind.png"}},
            {"type": "text", "text": "Summarize this wind map for sailors."}
        ]
    }]
)
```

The `media_type` and `data` keys belong to the base64 form and are absent here.